**`requires_action` idle events after a refusal**

A `requires_action` idle event, sent when a script's call waits on you, reports a preceding refusal in `stop_details`. In Claude Managed Agents (beta) with async tools, it does so even when the refusal gave no category or explanation. The field is `stopDetails` in Java and PHP and `StopDetails` in C# and Go. Later idle events can repeat the refusal until the next model request, so don't count each one as a new refusal.